**Bitbucket SSH hosts and the order of updates**

Carlos operates self-hosted runners for Claude Code, and his team's git remotes point at ssh.bitbucket.org. He normally lets developers update their CLIs first and patches runners later. This time that order causes trouble.

Claude Code 2.1.335 (December 3, 2026) began treating ssh.bitbucket.org as Bitbucket Cloud. Sessions name bitbucket.org as their source, `--teleport` matches them, and OpenTelemetry repository attributes report bitbucket.org.

On the self-hosted runner, this option was extended to cover bitbucket.org sources as well:

```
--git-ssh-rewrite ssh.bitbucket.org
```

Its key therefore needs access to those repositories. The release also changed how `ssh.bitbucket.org` and `altssh.bitbucket.org` sources are sent, so runners whose `--git-ssh-rewrite` lists only those hosts must be updated before users' CLIs are. Otherwise they clone over https. Carlos checks the key's access, updates the runners, and then lets the CLIs update.